An attorney has just taken over a small civil rights clinic whose procedures lived in her predecessor's head. There is no written guide for students and no standard sheet for first client meetings, so she has neither to upload.

The setup skill for the legal-clinic plugin in Anthropic's claude-for-legal repository, `cold-start-interview`, anticipates this. If the professor uploaded no handbook or intake form, Claude is told to make an offer at the end of Part 5, the practice-area templates step:

> "Want me to draft a starter clinic handbook and intake form from what you told me? Same content I just captured — supervision style, practice areas, jurisdiction — in a format you can edit and share with next semester's cohort."

The starter documents draw on answers she has already given in the interview. She can accept, edit the results and pass them to incoming students.